# Test plan for a Message Threads client wrapper

This plan covers a wrapper around `POST /v1/messages` on the Claude API that uses Message Threads (beta header `message-threads-2026-08-12`). A create request opens a thread, a continue request extends it, and a replay resends the full conversation in a new create request. Each case feeds the wrapper a simulated error and checks its reaction.

1. **404 `thread_not_found`.** The wrapper replays from its stored history.
2. **400 `thread_already_continued`, newer `id` on record.** The next continue request uses the latest response `id`.
3. **Same error, newer `id` never received.** The wrapper falls back to a replay.
4. **400 `thread_continue_in_flight`.** Two outcomes pass: waiting for the competing request and continuing from its `id`, or replaying instead of waiting.
5. **400 `thread_fingerprint_mismatch`.** The wrapper either resends with the fixed fields matching earlier requests or starts a new thread. Resending the same mismatched body fails the test.
6. **400 `thread_unsupported_request` with an unfamiliar value in `error.details.unsupported`.** The wrapper sends the request without `thread` rather than raising on the unknown value.
7. **400 with no `error_code`.** The parser must tolerate the missing field. Real requests produce this case when a continue request omits `previous_message_id` or contains `system` or `tools`.

A builder test guards against case 7 at its origin:

```python
assert body["thread"]["type"] == "continue"
assert "previous_message_id" in body["thread"]
assert "system" not in body and "tools" not in body
```

The last assertion checks for absent keys, because sending either one as `null` is still a 400.